**Were the short and long triage jobs tested with identical trigger points, or were the levers tuned per job?**

They were set separately for each job. In Anthropic's context lifecycle measurement on Claude Sonnet 5 (August 19, 2026), context editing on the 20-issue triage job cleared at least 2,000 tokens once the prompt passed 20,000. On the long variant, it cleared at least 40,000 tokens once the prompt passed 50,000. It kept the three most recent tool uses. Compaction was triggered at 50,000 input tokens on the 20-issue job and at 80,000 on the long one. The reported cost results hold for these settings: context editing cost 73% more on the short job and 4% more on the long one, while compaction cost 7% and 32% less.